Get archived file statistics and List archived files are two of the seven APIs tied to the Zoom classic OAuth scope that views recordings for all users. The remaining five are List recording registrants, Get registration questions, Get meeting recording settings, List all recordings, and Get a meeting transcript. As given in `classic-scopes.md`, the scope reference in the Zoom plugin of Anthropic's knowledge-work-plugins repository, this all-user viewing scope is `recording:read:admin`.